**Trying an MCP App's iframe before the connector is listed**

No Connectors Directory listing is needed to see whether a website renders inside an MCP App view. Preparation consists of declaring the origin and permitting Claude to frame the site. The sandbox host that serves the view derives from the server URL, so compute it for the address under test. After adding the server, open a unified Claude experience conversation on the web, request the view with the connector's name, allow the origins, and check the result. This route uses a custom connector (added by URL), where embedded sites reach only a limited set of organizations and not all conversations.